**Q: I've been a developer for fifteen years. My understanding is that Anthropic pitches Claude Code for bigger jobs like migrations, not only for writing snippets. Have I got that right?**

You have. Anthropic's Enterprise AI Transformation Guide describes Claude Code as an agentic coding solution and lists code generation, reviews and debugging among the things such tools assist with. It then adds what it calls more robust tasks, and gives feature prototyping and code migrations as examples. The guide's broader claim is that engineering teams undergo fundamental changes in their software development lifecycles as these tools take part in the work. Engineering is one of five functional areas that the guide presents as popular choices for an AI pilot project.